Having signed up for the Claude API on her own, the founder of a small event-planning assistant has never spoken to anyone at Anthropic. A client now asks to hold its own safety data, and she looks for a switch to flip.

The first step is approval. The feature is Enterprise Frontier Safeguards (EFS), which sends an eligible customer's safety data to a bucket that the vendor or the customer holds, and offering it to customers is in beta and requires Anthropic's approval of the company. A company with an Anthropic account team asks that team. Since she has none, she contacts the Anthropic sales team at https://claude.com/contact-sales.

The order matters as well: if her company isn't approved to use EFS itself, it applies for EFS first. On Amazon Bedrock, applying and setup follow the separate Bedrock guide for offering EFS.